**Q: How do I tell from Terraform whether an Anthropic telemetry destination is switched on?**

Read the `state` attribute of the `anthropic_beta_telemetry_destination` data source in the Anthropic Terraform provider. It shows whether the OpenTelemetry destination receives deliveries, and it has two nested read-only attributes, `enabled` and `disabled`. The `disabled` attribute carries a further `reason` that tells whether a caller or the API disabled the destination.

```hcl
data "anthropic_beta_telemetry_destination" "example" {
  destination_id = "tdst_..."
}

output "state" {
  value = data.anthropic_beta_telemetry_destination.example.state
}
```

Terraform does not change `state`. Enabling a destination again after the API has disabled it is done through the Console or the API.